# Design note: context edits for a tool-heavy agent

**Context.** Our agent calls the beta Messages API (`POST /v1/messages`) many times per task and accumulates tool uses and thinking blocks. The `context_management` parameter controls how Claude manages context across multiple requests, such as whether function results are cleared. Its `edits` array accepts three types: `clear_tool_uses_20250919`, `clear_thinking_20251015` and `compact_20260112`.

**Decision.** We use the two clearing edits. All numbers below are our own choices.

```json
{
  "context_management": {
    "edits": [
      {
        "type": "clear_thinking_20251015",
        "keep": {"type": "thinking_turns", "value": 2}
      },
      {
        "type": "clear_tool_uses_20250919",
        "trigger": {"type": "input_tokens", "value": 80000},
        "keep": {"type": "tool_uses", "value": 5},
        "clear_at_least": {"type": "input_tokens", "value": 10000},
        "exclude_tools": ["read_task_plan"],
        "clear_tool_inputs": true
      }
    ]
  }
}
```

**Thinking.** The edit retains thinking blocks for the two most recent assistant turns and removes them from older turns. Setting `keep` to `"all"` is the alternative to a turn count.

**Tool uses.**

- `trigger` is the condition that starts the clearing. We count input tokens, where the value must be at least 1; a trigger of type `tool_uses` is also available.
- `keep` retains five tool uses in the conversation.
- `clear_at_least` prevents small edits, since context is modified only if at least 10000 tokens can be removed.
- `exclude_tools` names tools whose uses are preserved from clearing, here our own `read_task_plan` tool.
- `clear_tool_inputs` as a boolean decides whether all tool inputs are cleared. A list of strings would select specific tool inputs to clear instead.